The count of certificate authorities (CAs) on a Claude Enterprise MCP tunnel goes up by one for each install of the tunnel stack that has a setup token. Since a tunnel can hold no more than two CAs, that increase is worth checking before the tunnel is extended to another cluster. A Docker Compose host added after the first one doesn't run setup and uses the first host's CA. What brings a new CA with an install is the setup token.